`anthropic_beta_external_storage` is a data source in the Anthropic Terraform provider, which is in public beta and has the source address `anthropics/anthropic`. It represents a storage bucket that sits in an organization's own cloud account. Once the storage is attached to a workspace, Anthropic writes that workspace's inference data to the bucket, and it does so for each workspace the storage is attached to.